On Monday morning an accounts payable clerk finds a pile of work items in her Duvo queue. Some are urgent, some carry the wrong status, some need to be run again, and a few new ones have to be added and tagged. Editing them one at a time would take the morning.

Duvo calls these items cases, and the Duvo plugin for Claude manages case queues in a connected Duvo workspace. Three of its case tools are bulk operations:

- `bulkUpdateCasePriority` matches the urgent items.
- `bulkUpdateCaseStatus` matches the ones with the wrong status.
- `bulkReprocessCases` matches those that need another pass.

For the new items, the plugin has `createCases`, and tagging corresponds to `assignCaseLabels`. All five tools appear in the plugin's listing in the Claude marketplace, where she can add Duvo to Claude and connect her workspace.